**Mapping two regions to buckets and one key in Python**

Serving end customers through both the `us` and `eu` regions means listing a bucket for each, and a key ID for each if you use your own key. Since one key can serve several regions, the same `ekey_` ID may appear twice. For Enterprise Frontier Safeguards (EFS, beta) on Google Cloud, this mapping is saved, under admin access, with `data_controls.update`:

```python
client = anthropic.Anthropic()
project_number = "123456789012"  # the project that calls Claude
key_id = "ekey_011CZkZFr7KpXc4nMgSvQh3w"

client.beta.organization.providers.google.projects.data_controls.update(
    project_number,
    cmek={"type": "enabled", "external_key_ids": {"us": key_id, "eu": key_id}},
    storage={
        "type": "enabled",
        "buckets": {
            "us": {"project_number": "BUCKET_PROJECT_NUMBER", "bucket_name": "YOUR_BUCKET_US"},
            "eu": {"project_number": "BUCKET_PROJECT_NUMBER", "bucket_name": "YOUR_BUCKET_EU"},
        },
    },
)
```